**What is Claude Ship, and does it only handle code that Claude wrote?**

Claude Ship is an Anthropic product that helps automate pull requests on GitHub, and the author of the code makes no difference: it handles pull requests whether a person or a coding agent wrote them. Three agents do the work: Code Review, PR Steward and Claude Approvals. Together they can review pull requests, work on fixes, and approve the ones that the team's policy allows. Anthropic attaches a warning, which is that Claude Ship uses AI and may miss bugs, security vulnerabilities or other issues.